The Zoho WorkDrive MCP connector, available through the Claude marketplace, works on files and folders across WorkDrive. According to its listing, it can search them, access them, organize them, upload them and manage them. An AI assistant connected through it handles these five kinds of operation in response to natural-language requests, and they apply to folders as well as to individual files.